Aisha's Model Context Protocol (MCP) server needs to read each user's GitHub repositories. Users already sign in to her server through their MCP client, so she is considering forwarding that same token to GitHub.

That shortcut is token passthrough, and the MCP Security Best Practices explicitly forbid it. MCP proposal SEP-1036 (2025-07-22) explains the gap she has hit: the MCP authorization specification covers only client-to-server authorization, not server-to-third-party authorization. A server that calls third-party APIs on a user's behalf needs a secure mechanism for the external OAuth flow, and URL mode elicitation provides it. Aisha's server sends an `elicitation/create` request with `mode: "url"`, a `url` for the user to open, a unique `elicitationId` and a `message` explaining why, and the user authorizes GitHub access in their browser. For requirements that may have changed since this Final proposal, she relies on the current MCP specification.